**Q: I'm thinking about joining one of the Claude Startup Webinars, but I assume it's one long lecture where the audience only listens. Is that right?**

No, each session sets aside time for questions. A Claude Startup Webinars session has two parts: it opens with a short presentation, and live Q&A comes after it. The presentation is described as short, so a long lecture isn't the format. These sessions are held live once a month for Claude Startups members, with the Anthropic team and partners going deep on a topic that startups are working through.